Two people on Ingrid's team judged the rules of a ticketing system, one through pop-up questions and one in the live progress pane. As the developer responsible, she wants to know where the answers went and whether one set erased the other.

In the code-modernization plugin for Claude Code, `modernize-review` merges answers into `analysis/$system/RULE_REVIEWS.json` (`$system` is the system's name). The pane's review deck, `/modernize-review-pane`, writes the same file. An earlier entry changes only when a new answer replaces it.

```json
{ "system": "<name>", "version": 1, "reviews": {
    "RULE-004": { "verdict": "confirmed", "at": "<ISO time>", "title": "<the rule's title>", "note": "<their words, optional>" } } }
```

The top level holds `system`, `version` (1) and `reviews`, an object keyed by rule id. Each entry has `verdict`, `at` (an ISO time), `title` and an optional `note`.